`thinking.display` is the Claude API request setting that turns on thinking titles when its value is `"titles"`. Anthropic launched thinking titles in beta on December 21, 2026, for Claude 4 and later models. They are short status lines that tell users what Claude is working on while it thinks, and they take the place of the thinking summary. The request must be a streaming request and must carry the `thinking-display-titles-2026-12-01` beta header.

```json
{
  "thinking": { "display": "titles" }
}
```